**How quickly does a CA revocation hit traffic on a Claude Enterprise MCP tunnel, and can we undo it if we pick the wrong one?**

The effect is immediate. Once a certificate authority (CA) is revoked, requests fail on every install that still uses it. They keep failing until one of two things happens: an Owner (Owner or Primary Owner in claude.ai) adds the CA again, or you replace the CA.

This matters most during the cleanup after correcting a wrong tunnel domain or ID. In that procedure, revoke a CA only on the wrong tunnel, and compare fingerprints first. If another install on that tunnel prints the same fingerprint as yours, keep the CA there.